**Sending a prompt to a Claude Managed Agents session from Go**

*New to this SDK. How do I give my running session some text to work on?*

A user message goes to the session as an event, through `client.Beta.Sessions.Events.Send` in the Go SDK's beta namespace. The params hold an `Events` slice of union values. Set `OfUserMessage` on the event union, then `OfText` on each content union:

```go
_, err := client.Beta.Sessions.Events.Send(ctx, session.ID, anthropic.BetaSessionEventSendParams{
    Events: []anthropic.BetaManagedAgentsEventParamsUnion{{
        OfUserMessage: &anthropic.BetaManagedAgentsUserMessageEventParams{
            Content: []anthropic.BetaManagedAgentsUserMessageEventParamsContentUnion{{
                OfText: &anthropic.BetaManagedAgentsTextBlockParam{
                    Text: "Review the auth module",
                },
            }},
        },
    }},
})
if err != nil {
    panic(err)
}
```

Both `OfUserMessage` and `OfText` take pointers, while `Text` is a plain string. If you plan to read the reply live, open the stream with `StreamEvents` before making this call, since a stream carries only events that occur after it opens.